**Separating overnight jobs from everyday traffic**

Yuki runs document-processing pipelines and wants to know how many tokens went through batch processing compared with ordinary requests. She has been estimating it from job logs. The Claude API's beta endpoint `GET /v1/organizations/analytics/usage` can filter on service tier with `service_tiers[]`, which accepts `batch`, `flex`, `flex_discount`, `priority`, `priority_on_demand` and `standard`. Filtering only narrows the data; `group_by[]=service_tier` is what breaks out values per tier:

```
GET /v1/organizations/analytics/usage?starting_at=2026-04-01T00:00:00Z&service_tiers[]=batch&service_tiers[]=standard&group_by[]=service_tier
```

The response has one row for each of the two tiers that had usage in the range. Without the filter, the same grouping covers every tier with usage. Yuki sends the request with an API key that has the `read:analytics` scope, or with an Admin API key. The endpoint isn't available to organizations with HIPAA readiness enabled, whose requests return a 400 error.